Scores for a meeting-summary app on the Claude API keep drifting between runs. The developer saved the model's summaries on Monday, rescored the same files on Tuesday, and got a different pass rate even though no summary had changed.

The test that Claude Platform's eval guidance prescribes isolates this: run the grader, the function or model that scores each output, twice on the same output. A deterministic grader returns the same result both times. When the result changes, the eval has grader variance stacked on top of model variance, the variation in what the model itself produces.

A grader should either be deterministic or have its variance known. For the summary app, the developer holds the saved summaries fixed, grades each one twice, measures how much the results differ, and reports that figure together with the eval scores.